**Q: I keep forgetting to run the portfolio report. Can the ip-legal plugin send renewal reminders on its own, and would I wait a week to hear about something urgent?**

The ip-legal plugin in Anthropic's claude-for-legal repository includes an agent called `ip-renewal-watcher` for this. It runs the portfolio skill on a schedule, weekly by default, and posts the Mode 2 deadline report (the output of `/ip-legal:portfolio --report`) to the channel named under Renewal alerts in the plugin's CLAUDE.md. Urgent items follow a different rule. If 🔴 items appear, meaning deadlines in a grace period or assets that have lapsed, the agent posts them immediately regardless of schedule.